**Where the Claude Code workspace trust dialog appears**

The workspace trust dialog, which asks whether you trust a folder, shows up in interactive terminal sessions of Claude Code. It doesn't appear in `claude -p` sessions or in SDK sessions. The Claude Code VS Code extension asks for the same trust before it starts a session, and its dialog is titled `Trust this folder in Claude Code?`.